**Q: I attached the wrong image in one of Claude Code's select dialogs. Can I get rid of it from the keyboard?**

Yes. Image attachment navigation in select dialogs has its own keybinding context, named `Attachments`, with four actions:

| Action | Default keys | What it does |
| :- | :- | :- |
| `attachments:next` | Right | Next attachment |
| `attachments:previous` | Left | Previous attachment |
| `attachments:remove` | Backspace, Delete | Removes the selected attachment |
| `attachments:exit` | Down, Escape | Exits attachment navigation |

While navigating attachments, use Left and Right until the wrong image is selected, press Backspace or Delete to remove it, then press Down or Escape to leave. Any of the four can be rebound in an `Attachments` block of `~/.claude/keybindings.json`.